**Setting up `vertex-raw-predict`. Should I create a Google service account for the agent server first?**

Not for this. With `inference.provider: gateway` and `format: vertex-raw-predict`, a self-hosted Claude Managed Agents server gets no Google credential. It authenticates to your gateway with the gateway's own credential, from the same `credentials` block that the other formats use, so that block stays unchanged. Only the `gateway` block is specific to the `rawPredict` format of Claude Models on Google Cloud (Google managed):

```yaml
inference:
  gateway:
    url: "https://llm-gateway.example.com/v1/projects/my-project/locations/global/publishers/anthropic/models/{model}:rawPredict"
    format: vertex-raw-predict
    model_map:
      claude-opus-5-6: "claude-opus-5-6"
```

The URL has to end in `/{model}:rawPredict`, and values in `model_map` can't include a colon.